# Worked Example: Retries and Second Turns on Vercel Sandboxes

Consider one managed-agent session served by the Vercel self-hosted sandbox quickstart from `anthropics/claude-quickstarts`. Its first `session.status_run_started` webhook has already led the function `api/webhook.ts` to claim the work item and create a sandbox. Three things can follow.

**Case 1: the delivery is retried.** The function deduplicates deliveries on the event ID, holding that record in the instance's memory with separate tracking for "handled" and "in flight". Suppose Vercel serves the retry from a different instance, which has no record of the event. The deduplication misses, as a best-effort mechanism may. No harm results, since claiming a work item is atomic on the server.

**Case 2: a second turn, with Vercel KV attached.** Vercel Sandbox has neither tags nor lookup by name, according to the quickstart, so finding the earlier sandbox takes external state. Here `KV_REST_API_URL` and `KV_REST_API_TOKEN` are set, and the first delivery saved `session_id → sandbox_id`. On the new `run_started`, the function reuses the sandbox if it is running and calls `extendTimeout()`, letting the active session stay on the same VM.

**Case 3: a second turn, without KV.** The function creates a fresh sandbox, as it does for every delivery in this configuration. If that leaves the session with a duplicate runner, `SessionToolRunner` dedups the tool calls. The quickstart describes the extra runner as "wasteful, not wrong."

In all three cases the sandboxes land on the deployer's Vercel bill. That holds for sessions started by anyone who can create one in the workspace with this `environment_id`, which is why the quickstart calls the environment the unit of trust.